The standalone Claude Design site, claude.ai/design, closes on December 14, 2026. Anthropic gave this date in a changelog entry published on December 1, 2026, the same entry that announced Claude Design's move into Claude. Users with projects on the standalone site are told to move them into Claude or download them before the closing date.